**Manual approval or server-side checks for agent tool calls**

Consider a custom tool in Claude Managed Agents that updates records in your system. You might want to sign off on every invocation, or you might prefer that the server evaluate each one. Both options became available on December 9, 2026 as permission policies: personal sign-off is `always_ask`, and server evaluation is `auto`. Whichever you pick, write your application so that it executes allowed calls and no others.